`prod-inference`, the example Claude Workload Identity Federation (WIF) rule for AWS STS, accepts tokens from the IAM role `inference-worker` in account `123456789012` with the audience `https://api.anthropic.com`. It maps them to an Anthropic service account, with the `workspace:developer` OAuth scope and a token lifetime of 600 seconds.

```json
{
  "name": "prod-inference",
  "issuer_id": "fdis_...",
  "match": {
    "subject_prefix": "arn:aws:iam::123456789012:role/inference-worker",
    "audience": "https://api.anthropic.com"
  },
  "target": { "type": "service_account", "service_account_id": "svac_..." },
  "workspace_id": "wrkspc_...",
  "oauth_scope": "workspace:developer",
  "token_lifetime_seconds": 600
}
```